**How to index a SQLite schema for retrieval**

These steps follow the Claude Cookbook's Text to SQL guide (Python, published September 23, 2024). They prepare a SQLite schema for Retrieval Augmented Generation (RAG), in which only columns relevant to a question are placed in Claude's prompt. `VectorDB` is a small class defined in the guide that embeds text with VoyageAI's `voyage-2` model and saves the result to `./data/vector_db.pkl`.

```python
vectordb = VectorDB()

if not vectordb.embeddings:
    with sqlite3.connect(DATABASE_PATH) as conn:
        cursor = conn.cursor()
        cursor.execute("SELECT name FROM sqlite_master WHERE type='table';")
        schema_data = [
            {
                "text": f"Table: {table[0]}, Column: {col[1]}, Type: {col[2]}",
                "metadata": {"table": table[0], "column": col[1], "type": col[2]},
            }
            for table in cursor.fetchall()
            for col in cursor.execute(f"PRAGMA table_info({table[0]})").fetchall()
        ]
    vectordb.load_data(schema_data)
```

1. **Check for saved work.** Creating `VectorDB()` loads the pickle file if it exists. The `if not vectordb.embeddings:` guard skips indexing when embeddings are already stored, so they are reused and not computed again.
2. **List the tables.** The query against `sqlite_master` returns each table name.
3. **Read the columns.** `PRAGMA table_info(...)` returns one row per column, in which `col[1]` is the name and `col[2]` is the type.
4. **Build one item per column.** The `text` value is what gets embedded, and `metadata` is what a search returns.
5. **Embed and save** by passing the list to `load_data`.

Finish with a test search:

```python
results = vectordb.search("What is the average salary of employees in each department?")
for result in results:
    print(f"Similarity: {result['similarity']}, Metadata: {result['metadata']}")
```

Every result has a `similarity` score and the column's `metadata`. On the guide's test database of `employees` and `departments`, the three best matches were `employees.salary` (about 0.73), `employees.department_id` (about 0.73) and `departments.name` (about 0.68).